**Curious pattern here: Anthropic's Claude Tag plugins go into our Bundle fine, while every other plugin I try is refused. What single switch would cause that?**

Check whether your organization has turned skills off in claude.ai. With skills off, adding a plugin to a Claude Tag Bundle through Update Bundle Plugins returns `400` with `plugin_not_available`. The exemption covers plugins that Anthropic publishes for Claude Tag, which matches what you see. It's narrower than all Anthropic plugins. The API checks only plugins the Bundle doesn't already hold, so existing ones don't trigger the error. The Claude Tag API is in beta and limited to Claude Enterprise organizations.